Owen ships several small fixes a day, each from its own conversation with Claude. By the end of the week his sidebar is crowded with finished work, and he cleans it up by hand after checking which pull requests have landed.

The Code tab of the Claude Desktop app can do that cleanup through auto-archive. Each conversation in the Code tab is a session, listed in the sidebar. With auto-archive on, a session is archived automatically once its pull request merges or closes.

To enable it, Owen opens **Settings > Code** or **Settings > Claude Code** and turns on auto-archive. A pull request that is closed without merging also triggers the archive.